SEP-3392 (Final, created 2026-09-25) makes Beta a required step in the Model Context Protocol (MCP) extension lifecycle: an extension MUST NOT skip Beta. The lifecycle runs from Experimental to Beta, and then to Stable or the core specification. The rule has one exception, which is a waiver granted by the Core Maintainers through a recorded vote. This is the requirement as accepted, and the current MCP specification and changelog are authoritative for later changes.